**The stream has ended and everything is on screen. With compaction switched on, must I rebuild the assistant turn from the raw events by hand before the next request?**

No rebuilding is needed in the Anthropic Python SDK. The stream object accumulates the message, and `stream.get_final_message()` returns it. Append that message's `content` as the assistant turn. This matters for threshold compaction (beta `compact-2026-01-12`) on the Claude Messages API, because the `compaction` block holding the summary has to go back on later requests for the conversation to continue with the shortened prompt.

```python
with client.beta.messages.stream(
    betas=["compact-2026-01-12"],
    model="claude-opus-5-6",
    max_tokens=16000,
    messages=messages,
    context_management={"edits": [{"type": "compact_20260112"}]},
) as stream:
    for event in stream:
        pass  # render events here

    message = stream.get_final_message()
    messages.append({"role": "assistant", "content": message.content})
```